After converting a run of instrument data into Allotrope Simple Model (ASM) JSON, a data manager wants to confirm that fields ended up inside the right nested documents before sharing the file with colleagues. The instrument-data-to-allotrope skill, part of the bio-research plugin in anthropics/knowledge-work-plugins, provides the `validate_asm.py` script to check for nesting issues. She runs it with her converted file and passes a known-good file through the `--reference` option:

```bash
python scripts/validate_asm.py output.json --reference known_good.json
```

The check is worth running because the skill's Field Classification Guide calls flattening a common mistake. Flattening means placing fields directly on measurement documents when they should be wrapped in structures such as `sample document`, and the guide says it breaks schema compliance and loses semantic context.